**How long each Claude API key lives: a data science team's inventory**

Organizations on Claude Platform often give each team a workspace for cost allocation and access control. Engineering might get developer access, support might get limited access for customer tools, and data science might hold its own API keys. A team that holds keys should know what happens to each one as people come and go. Consider three keys in a data science workspace after an analyst, Mei, departs.

**Mei's personal key.** If she is removed only from the workspace, the key stops working there shortly afterward. If she is removed from the whole organization, the key is archived. Archiving is permanent for that key: should Mei be re-invited, she creates new keys, because archived ones are not restored.

**The service account key for the training pipeline.** Mei created it, yet it keeps working after she is removed. Its fate follows the service account. Remove that account from the workspace and the key stops working in the workspace shortly after.

**An old workspace key.** This is a legacy key without an owner, so removing Mei from the workspace leaves it functioning.

| Key | Person removed from workspace | Ends in the workspace when |
| --- | --- | --- |
| Personal | Stops shortly after | Its user is removed |
| Service account | Keeps working | Its service account is removed |
| Workspace (legacy) | Keeps working | Not tied to a user's removal |

Team-based layouts depend on workspace roles and API keys, which work differently on Claude Models on Google Cloud (Anthropic managed) and on Claude Platform on AWS. Teams on those platforms need to review access there before planning workspaces.